# Decision Guide: Fitting Claude Code to Your Terminal and Installation

Claude Code 2.1.129 and 2.1.132 gave individual users several controls over display, search and updates. Each question below points to one of them.

**Do you want the conversation to stay in your terminal's native scrollback?** Opt out of the fullscreen alternate-screen renderer. Version 2.1.132 added an environment variable for this:

```bash
export CLAUDE_CODE_DISABLE_ALTERNATE_SCREEN=1
```

**Is your terminal one that synchronized-output auto-detection misses?** Emacs `eat` is an example of such a terminal. Version 2.1.129 added a variable that force-enables synchronized output:

```bash
export CLAUDE_CODE_FORCE_SYNC_OUTPUT=1
```

These two variables address separate matters. The first opts out of a renderer, and the second turns on an output mode that detection did not enable.

**Did you install with Homebrew or WinGet, and do you want upgrades to run for you?** Set `CLAUDE_CODE_PACKAGE_MANAGER_AUTO_UPDATE`, introduced in 2.1.129. On those two kinds of installation, Claude Code then runs the upgrade command in the background and prompts you to restart.

**Are you hunting for an earlier prompt?** Press Ctrl+R to open the history picker. As of 2.1.129 it starts by searching all prompts across all projects, which matches how it worked before 2.1.124. When that is too broad, press Ctrl+S to narrow the search to the current project or session.